Keeping an incident response Skill identical on claude.ai, in Claude Code and on the Claude API takes deliberate work, because custom Agent Skills have no sync across those surfaces. The recommended arrangement has two pieces. First, treat the Skill's source files in Git as the only authoritative copy, the single source of truth. Second, build an in-house synchronization process so that each surface stays consistent with the others.